**Q: Long chat, turn 3 got refused and a backup answered. Do turns 4, 5 and 6 each repeat that refuse-then-retry dance?**

Typically not, thanks to sticky routing, part of the Claude API's server-side fallback beta. Once a fallback model has answered, later requests in the conversation go straight to it. The model you requested doesn't run and isn't billed, and the turn counts only against the fallback model's rate limits.

To qualify, a request must set `fallbacks`, name the same model, and start with the same `system`, `tools` and messages. Requests under zero data retention, with customer-managed encryption keys, or continuing a message thread don't get it. It is also best effort: the requested model can run again at any time, so handle both outcomes.